**Q: Our codebase is pinned to `claude-opus-4-5`-era models. Which Opus IDs does Claude Managed Agents accept?**

The Claude Managed Agents beta supports seven Opus models:

- `claude-opus-5-6`
- `claude-opus-5-5`
- `claude-opus-5`
- `claude-opus-4-8`
- `claude-opus-4-7`
- `claude-opus-4-6`
- `claude-opus-4-5-20251101`

For your generation, the listed ID is the dated one, `claude-opus-4-5-20251101`; the other six carry no date suffix. The model is part of the agent, together with its system prompt, tools, MCP servers and skills. In the Python SDK you pass it as the `model` argument of `client.beta.agents.create`, for instance `model="claude-opus-4-8"`.